**The 400-Bundle threshold in Claude Tag**

Once an organization has 400 or more Claude Tag Bundles, a request to make another one returns status 400. When creation does succeed, the Bundle (an object that can later hold Plugins and GitHub repository access, among other things) starts out granting nothing, with no attachment to anything. Both behaviors belong to Create Bundle in Anthropic's beta Organization API:

```
POST /v1/organizations/claude_tag/bundles
```